**Q: So with Hostinger Connector I just type what I want in normal words, and there's no command list to learn?**

Yes. The Hostinger Connector plugin for Claude Code has no commands to memorize. You describe the outcome, and Claude picks the right tool or deployment skill for it. The plugin's marketplace listing suggests these prompts to try:

- "deploy my static site to Hostinger"
- "deploy this Next.js app to example.com"
- "create an A record pointing example.com to 1.2.3.4"
- "show VPS metrics for the last 24 hours"

The first two are deployments, the third is a DNS edit, and the fourth is VPS monitoring, so the same plain-language approach applies across different Hostinger services.